**Worked example: what the placeholders mean for two legal teams**

Files in the Legal Productivity Plugin, part of Anthropic's knowledge-work-plugins GitHub repository, refer to tools with a `~~category` placeholder. The placeholder means whichever tool the user has connected in that category. For instance, `~~cloud storage` could be Box, Egnyte, or some other storage provider that has an MCP server. Consider two hypothetical in-house legal teams and four placeholders: `~~calendar`, `~~email`, `~~chat` and `~~e-signature`.

**Team A uses the included servers.**

- `~~calendar` means Google Calendar, the MCP server the plugin includes for that category.
- `~~email` means Gmail, which is also included.
- `~~chat` means Slack, the included chat server.
- `~~e-signature` means DocuSign, the included signing server.

**Team B connects the products listed as other options.**

- `~~calendar` means Microsoft 365.
- `~~email` also means Microsoft 365, since the plugin's CONNECTORS.md file names it as the alternative for both calendar and email.
- `~~chat` means Microsoft Teams, the alternative to Slack.
- `~~e-signature` means Adobe Sign, the alternative to DocuSign.

Both teams work from the same placeholders, and only the connected tools differ. A reference to `~~chat` points to Slack for Team A and to Microsoft Teams for Team B, while `~~e-signature` points to DocuSign in one case and Adobe Sign in the other.

Whichever tools are connected, the plugin's README warns that it assists with legal workflows but does not provide legal advice.